Targeting the right scaffolds is easier with evidence about the students, so once the tiered plan has been generated the teacher is asked for whatever formative data exists. Oral reading fluency (ORF) scores, running records, a phonics screener and writing samples all qualify, and informal notes on where students got stuck are welcome too. The request changes with grade band, one version for K–5 and another for 6–12. Rule R8 of the ELA reference in Anthropic's `k12-lesson-differentiation` skill gives Claude this follow-up step.